**I assumed Google Search Console by Markifact was just a single connector that points at a Google address. Have I got that right?**

Not quite. According to its Claude marketplace listing, the Google Search Console by Markifact plugin includes three things. The first is a connector named Markifact, and the address it connects to is `api.markifact.com`, which is not a Google address. The other two are components named `getting-started` and `google-search-console`. The `getting-started` component covers onboarding and the plugin's workflow, while `google-search-console` is for working with Google Search Console through Markifact.